Three names need to go on a task sheet at a rail-freight operator, where a developer is adding safeguards to a wagon-allocation assistant. He isn't sure which colleague does which job.

For Enterprise Frontier Safeguards (EFS), in beta on Claude Models on Google Cloud (Anthropic managed), the work divides by role:

| Role | Job |
| --- | --- |
| Cloud admin | Runs a setup file from the Claude Console that creates the Google Cloud Storage bucket and a key and gives Anthropic access |
| Organization Admin | In the Claude Console, connects the bucket, turns on EFS for each workspace, and attaches any key |
| Reviewers | Review Safety Cases after setup |

The reviewers come from the operator's own team. Since the setup file creates the bucket, the cloud account and region should be chosen before the cloud admin runs it.